App type, scopes and user re-consent are the three things to examine when Zoom refuses a chat request's token. The app type question is whether the app is General App OAuth or another type, and the consent question is whether the user consented again once the scopes changed. The partner-built Zoom plugin for Claude, in the `anthropics/knowledge-work-plugins` repository, gives these checks in the Notes of its team-chat API reference, which covers the Team Chat and Chatbot APIs, for "invalid access token" errors.